**Do I really need to reread fifty prompt templates just because we're replacing Claude Haiku 3 with Claude Haiku 5.5?**

It's a listed step of the migration, so plan time for it. Claude 4 and later models, a group that includes Claude Haiku 5.5, have a more concise and direct communication style, and they need explicit direction. A template written for Claude Haiku 3 or Claude Haiku 3.5 was tuned against a model from before that shift.

As you read each one, ask whether it states what you want or leaves the model to guess. If you need a longer explanation or a particular level of detail, say so in the prompt. Anthropic's "Prompting Claude Haiku 5.5" and "Prompting best practices" guides are the references to check against.